Frequently filing reports about Claude content that are manifestly unfounded can lead Anthropic to stop processing that person's notices. Frequently providing manifestly illegal content carries a different consequence: the user can be suspended. These two outcomes are rights that Anthropic reserves as part of handling reports about Claude content. In either situation the person is warned first, because Anthropic commits to giving a warning ahead of suspension.